Generation that halts partway through an idea, with no attempt to wrap up, is what a Claude API caller gets when the output limit is hit. The value of that limit is invisible to the model, which keeps writing until the cutoff arrives. The parameter behind it is `max_tokens`, and such a response carries `stop_reason: "max_tokens"`. Its role is a backstop, and it should not be lowered as a way of tuning spend.